**What exactly does the teacher see when the lesson-planning skill offers a draft?**

Step 4 of Anthropic's k12-lesson-plan-creation skill gives the wording: "Should I build a full classroom-ready packet (lesson plan + student materials, as editable, printable documents), or do you want to see a quick draft first?" Two options follow, "Go ahead and build it" and "Quick draft first". Claude poses it with a structured question tool if the conversation has one, and in ordinary chat if not. The skill places this wording inside the question itself, since a teacher may answer without reading the chat text around it.